`read:compliance_org_data` is a Compliance Access Key scope for Claude's Compliance API. It reads organization metadata (names, types, roles, and groups) and the effective settings in force for organizations under the Claude Enterprise parent organization. It also reads an organization's Security posture, meaning the current results of most of its security controls, with the attestations that the response shows. User listings and group membership are outside this scope and require `read:compliance_user_data`.